**Where to try the new agent loop first**

Upgrading a desktop agent to Claude Opus 5.5 on the Claude API or Google Cloud means rewriting both the request and the agent loop, since `computer_20251124` gets a 400 there. A model that takes the old tool as well as the computer toolset (`computer_toolset_20260801`) lets you check the rewritten code before switching models. Claude Opus 5 is that model for computer use. Send the two forms in separate requests, because they cannot be combined.